PASS, PASS WITH WARNINGS and FAIL are the three overall statuses that a Claude Agent SDK application can receive when it is verified. Alongside the status, the report separates critical issues, which prevent functionality, from warnings, which flag suboptimal patterns. It also includes a list of passed checks and specific recommendations that cite SDK documentation. Reports of this form come from `agent-sdk-verifier-ts` and `agent-sdk-verifier-py` in the Agent SDK Development Plugin.